**I want my Claude Managed Agents coding agent to have the toolset but not web search or web fetch. I assumed the toolset was all or nothing. Is it?**

It isn't. The `agent_toolset_20260401` entry in the agent's `tools` array accepts two kinds of settings. `default_config` holds the toolset's defaults, such as a permission policy, and `configs` is a list of settings for individual tools, identified by `name`. In the TypeScript SDK:

```ts
const agent = await client.beta.agents.create({
  name: "Coding Assistant",
  model: "claude-opus-5-6",
  system: "You are a helpful coding agent.",
  tools: [
    {
      type: "agent_toolset_20260401",
      default_config: { permission_policy: { type: "auto" } },
      configs: [
        { name: "web_fetch", enabled: false },
        { name: "web_search", enabled: false },
      ],
    },
  ],
});
```

The two `enabled: false` entries switch off web fetch and web search, while `default_config` sets the permission policy type to `auto`.